Approved Claude SMB Trainers are organizations that Anthropic trained to run Claude workshops in their own communities. Their training came through dedicated "Train the Trainer" events that Tenex and Anthropic hosted in San Francisco and New York City over the summer. At the fall release of Claude for Small Business, Anthropic said it would announce community-run Claude workshops hosted by these trainers in the coming weeks.